# Worked example: switching a Claude API organization webhook endpoint off and on

An operations team runs a service that receives deliveries from an organization webhook endpoint, a beta Claude API feature that is unavailable to organizations with HIPAA readiness enabled. Anthropic has already turned the feature on for their organization. Before that, every request would have returned `404`. The team plans to rebuild the receiving service and wants deliveries to stop in the meantime.

**Stopping deliveries.** They update only the `state` field:

```bash
curl https://api.anthropic.com/v1/organizations/webhooks/$WEBHOOK_ENDPOINT_ID \
    -H 'Content-Type: application/json' \
    -H 'anthropic-version: 2026-10-21' \
    -H 'anthropic-beta: webhooks-2026-10-07' \
    -H "Authorization: Bearer $ANTHROPIC_API_KEY" \
    -d '{"state": "disabled"}'
```

Deliveries to the endpoint stop.

**During the rebuild.** Suppose an `external_key.failed` event happens, and the endpoint has that type among its enabled events. Because the endpoint is disabled at that moment, the event is never delivered.

**Resuming.** With the new service ready, they repeat the call with a different body:

```json
{"state": "enabled"}
```

This update does two things: deliveries resume, and `disabled_reason` is cleared. It does not bring back the `external_key.failed` event from the rebuild. The team will not learn of that failure through this endpoint.

One engineer first tried the resume call without the `anthropic-beta: webhooks-2026-10-07` header and received `404`, the same response a nonexistent API would give. The header is required on every request, including one that only flips `state`, and adding it back fixed the call.